# GPLv3 Options 6(a), 6(b) and 6(c) Compared

Section 6 of the GNU General Public License v3.0, reproduced for FFmpeg 7.0.2 in the `THIRD_PARTY_NOTICES.md` file of the anthropics/skills repository, covers conveying a covered work as object code, meaning any non-source form. Conveying is passing a work on so that others can make or receive copies. It is allowed under the terms of sections 4 and 5, and only if the machine-readable Corresponding Source (the source needed to generate, install, run and modify the work) is also conveyed under the license in one of several listed ways. The first three differ as follows.

| Option | How the object code travels | What accompanies it | Limits |
|---|---|---|---|
| 6(a) | In, or embodied in, a physical product | The Corresponding Source itself | It must be on a durable physical medium customarily used for software interchange |
| 6(b) | In, or embodied in, a physical product | A written offer to anyone who possesses the object code | The offer is valid for at least three years and for as long as spare parts or customer support are offered for that product model |
| 6(c) | As individual copies | A copy of the written offer | It is allowed only occasionally and noncommercially, and only if the object code was received with an offer under 6(b) |

A 6(b) offer promises one of two things: the source on a durable physical medium, priced at no more than the reasonable cost of physically conveying it, or access to copy it from a network server at no charge.

Whichever option applies, Corresponding Source includes interface definition files associated with the work's source files. It also includes source for shared libraries and dynamically linked subprograms that the work is specifically designed to require. Material that users can regenerate automatically from other parts need not be included. For a work already in source code form, the Corresponding Source is that same work.